On-call staff at a solar panel installer need a one-page cheat sheet for the agent that drafts site surveys: how to see all runs, look into one, halt one and remove one, from a terminal with no SDK installed.

Claude Managed Agents calls each run a session, and four raw HTTP calls cover the list. All four share the same common headers, including the `managed-agents-2026-04-01` beta header.

```bash
HEADERS=(
  -H "Content-Type: application/json"
  -H "x-api-key: $ANTHROPIC_API_KEY"
  -H "anthropic-version: 2026-10-21"
  -H "anthropic-beta: managed-agents-2026-04-01"
)

curl https://api.anthropic.com/v1/sessions "${HEADERS[@]}"
curl https://api.anthropic.com/v1/sessions/$SESSION_ID "${HEADERS[@]}"
curl -X POST https://api.anthropic.com/v1/sessions/$SESSION_ID/events \
  "${HEADERS[@]}" -d '{"events": [{"type": "user.interrupt"}]}'
curl -X DELETE https://api.anthropic.com/v1/sessions/$SESSION_ID "${HEADERS[@]}"
```

The first `GET` lists sessions, and the second fetches the details of one. Interrupting is a `POST` of a `user.interrupt` event to the session's events path. Deleting uses the same URL as fetching details, with the `DELETE` method.